On August 25, 2026, the top tier of the Claude Partner Network gained a new member. That tier is called Global Premier, and the firm announced as joining it that day was Bain & Company. The membership came together with a global partnership under which Bain and Anthropic set out to help enterprises deploy AI, building on Bain's rollout of Claude to its 19,000 employees.